Whose infrastructure runs the model when a Microsoft customer calls `claude-fable-5-2` or `claude-mythos-5-2`? It is Anthropic's. Claude Fable 5.2 and Claude Mythos 5.2 are both hosted on Anthropic infrastructure when accessed through Claude in Microsoft Foundry. Of the two, Claude Mythos 5.2 comes with an access condition, because only an organization verified through one of Anthropic's verification programs can use it.